**Q: I've seen pattern audit prompts for Claude Cowork that ask who owns each surface and how it performed. I only want to know which pattern to reuse. Why add those?**

Each request pays off after the audit. A pattern consistency audit lists the existing surfaces that solve your design problem, and you'll need to talk to the teams behind them either way. Asking Claude for the owning team makes the audit double as your stakeholder list. Asking how each surface performed, through engagement or conversion if you have it, changes the basis of the recommendation from taste to evidence that you can bring to the design crit, your team's critique session.